**I'm building the UI for an MCP client, and some objects come with both a `name` and a `title`. Which one should users see? And what if `title` is missing?**

Show `title` when it is there. In the Model Context Protocol (MCP) 2026-07-28 schema, types such as `PromptReference` (the object that identifies a prompt) carry both fields. `name` is intended for programmatic or logical use. The optional `title` is meant for UI and end-user contexts, written to be easily understood even by people unfamiliar with domain-specific terminology.

When `title` is absent, fall back to `name` for display. A prompt named `code_review` with no title would simply appear as `code_review`. One exception applies to a `Tool`: if its `annotations.title` is present, give that precedence over `name`.